**How the Claude Security plugin turns a finding into a patch**

The Claude Security plugin scans a codebase for vulnerabilities inside a Claude Code session and writes a report in which every finding has an ID, such as `F3`. Fixing those findings is a second job that you start yourself. It needs Git, because patching supports no other version control system.

There are two ways to begin. You can open the `/claude-security` menu and choose **Suggest patches**, or you can type a plain request such as "fix finding F3". You then select the findings from the report that you want addressed.

Drafting takes place in a scratch copy of the repository. That separation is not a guarantee, since an agent can still change one of your real files by mistake. Run this check once the job ends:

```bash
git status
```

A drafted patch goes to a second agent, independent of the one that wrote it. This reviewer runs the project's tests when it is able to, and it reads the diff on its own terms, looking for anything new that the change might bring in. The reviewer has to vouch for three things: the patch addresses its one finding, it adds no new vulnerability, and it leaves behavior otherwise unchanged. If any of the three can't be confirmed, you receive a short note with the reason and no patch.

Patches that pass are saved in the report's `patches/` folder, one `F<n>.patch` for each patched finding, with a note named `F<n>.md` beside it that explains the change. The plugin never applies a patch automatically. You either ask Claude to apply one and open a pull request, or you apply it from your shell at the root of the repository.